`ThinkingConfigAdaptive` replaces the fixed token budget for C# applications that call Claude Fable / Mythos 5/5.1/5.2, Opus 4.6+ or Sonnet 4.6+. It turns on adaptive thinking, the recommended mode for Claude 4.6+ models, in which Claude makes a dynamic decision about when to think and how much. In the Anthropic C# SDK it is assigned to `Thinking` and needs no `BudgetTokens` figure:

```csharp
Thinking = new ThinkingConfigAdaptive { Display = Display.Summarized },
```

The `Display` setting shown here opts in to summarized thinking text.